The statistical-analysis skill in Anthropic's Data Analyst plugin tells Claude to always communicate uncertainty in a forecast by providing a range, not a point estimate. Its model sentence is "We expect 10K-12K signups next month based on the 3-month trend", and the one it rejects is "We will get exactly 11,234 signups next month". The skill says to escalate to a data scientist for non-linear trends, multiple seasonalities, external factors (marketing spend, holidays), or when forecast accuracy matters for resource allocation.